A toy manufacturer has two installations of self-hosted Claude Managed Agents: five servers on Kubernetes for a product-copy agent, and three on Docker Compose for testing, each with its own database. Both use the PgBouncer connection pooler in transaction mode, which they must leave before upgrading to 0.20.0. The database administrator asks how many connections to allow.

The allowance is per server and depends on the platform: 58 connections for each server on Kubernetes, and 29 for each server on Docker Compose. For this company, that comes to 5 × 58 = 290 for the Kubernetes installation and 3 × 29 = 87 for the Compose one.

The allowance must exist in the database and in any pool, so checking only one of them isn't enough. It also comes first: allow the connections, and only then switch to a direct connection or to PgBouncer's session mode.